# Design note: organization roles and Workspace roles in the Claude Console

**Context.** A company runs several Workspaces in the Claude Console and wants each team lead to administer their own team's Workspace. The finance manager needs visibility into all of them.

**Available building blocks.** The Console offers six roles, each with specific permissions meant to help teams manage API access securely: User, Claude Code User, Limited Developer, Developer, Billing, and Admin. Permissions work in two layers. The organization-level role is the baseline, and a Workspace role can grant additional permissions beyond it.

**Decision 1: team leads get elevated access per Workspace.** A lead can remain a User at the organization level and be granted Admin permissions within the specific Workspaces that they run. The rejected alternative was making each lead an organization Admin. Organization Admins automatically receive Workspace Admin permissions in all Workspaces, so that choice would give every lead administrative power over every other team's Workspace too.

**Decision 2: the finance manager gets the organization Billing role.** Holders of that role can view cost, usage, and limit values across all Workspaces, which matches the need for a company-wide picture of spending.

**Decision 3: organization Admin is kept for people who oversee everything.** Since Workspace Admin permissions come with the organization Admin role automatically, nobody has to grant these people Workspace Admin one Workspace at a time.

**Result.** Two organization roles carry reach into every Workspace: Admin brings Workspace Admin permissions, and Billing brings a view of cost, usage, and limits. The team leads gain their extra permissions through Workspace roles.